A university teaching assistant, Oluwaseun, writes C++ example programs for an introductory systems course. He keeps finding typos only after he compiles, he forgets exact function names, and his indentation drifts from file to file. He wants one tool in Claude Code that addresses all three annoyances.

The Clangd LSP plugin for Claude Code is aimed at exactly these. According to its marketplace listing, it provides three things for C/C++ projects: real-time error detection, code completion and automatic formatting. Error detection speaks to the late-discovered typos, completion to the forgotten names, and formatting to the uneven indentation.

These capabilities come from clangd, the official LLVM/Clang language server, which the plugin integrates into Claude Code. Oluwaseun would need clangd installed on his computer for the plugin to work.